An Admin API key (`sk-ant-admin...`) that works for most organization management on Claude Platform gets rejected when a script turns to service accounts, federation issuers or federation rules. It is also refused for creating, changing or deleting a telemetry destination. No API key is accepted for these Admin API requests. The credential they need is an `org:admin` OAuth token, sent as `authorization: Bearer`.